# Code review: a shortened tool turn in a Ruby MCP client

A teammate trimmed the loop body of the Ruby client from the Model Context Protocol (MCP) "Build an MCP client" tutorial (docs version 2026-07-28), which uses `claude-haiku-5-5` and the Anthropic Ruby SDK:

```ruby
messages << { role: "assistant", content: final_text.join("\n") }
tool_uses.each do |tool_use|
  result = @mcp_client.call_tool(name: tool_use.name, arguments: tool_use.input)
  messages << { role: "user", content: [
    { type: "tool_result", tool_use_id: tool_use.id, content: result.to_s }
  ] }
end
response = anthropic_client.messages.create(
  model: ANTHROPIC_MODEL, max_tokens: MAX_TOKENS, messages: messages
)
```

**The assistant turn loses blocks.** Joining text discards tool requests and thinking. The API rejects a follow-up unless thinking blocks come back unmodified and signed. The tutorial's `assistant_content(response)` helper rebuilds all four `Anthropic::Models` block kinds: `TextBlock` becomes `text` (field `text`), `ToolUseBlock` becomes `tool_use` (`id`, `name`, `input`), `ThinkingBlock` becomes `thinking` (`thinking`, `signature`), and `RedactedThinkingBlock` becomes `redacted_thinking` (`data`).

**The result is not unpacked.** After `call_tool`, the content sits at `result.dig("result", "content")` and the failure flag at `result.dig("result", "isError")`. The content is a list of block types, of which the tutorial forwards only the text, and the flag travels on as `is_error`.

**Results are split across messages.** The tutorial gathers one turn's `tool_result` blocks, each carrying `tool_use_id` and `is_error`, into a single user message, inside a loop bounded by `MAX_TOOL_TURNS`.

**The follow-up omits `tools`.** Claude needs them on each request to continue calling tools, which is why the `chat(messages, tools)` helper always passes `model`, `max_tokens`, `messages` and `tools` to `messages.create`.

With `tool_results` built by mapping over every tool use, the ending reads:

```ruby
messages << { role: "assistant", content: assistant_content(response) }
messages << { role: "user", content: tool_results }
response = chat(messages, available_tools)
```